On reporting to a business owner, the "Absent is not zero" file in Anthropic's Small Business plugin says: "The owner does not need the mechanism. They need to know which numbers to trust." When something genuinely cannot be determined, the skill should say that and stop. The file holds that a named gap is useful and that a fabricated zero is worse than silence, because the owner acts on it and the outputs get forwarded to banks, boards and accountants.